Migrating a piece of shared code in place breaks every consumer outside the migration that relies on it. Three choices exist for such a node, and one must be made explicitly before changing it in place: keep it buildable for both old and new consumers through the transition, bring the consumers into scope, or schedule the break. The code-modernization plugin for Claude Code finds these outside users of code in `legacy/$system` during Check 6 of modernize-preflight, where they are reported as inbound dependencies, or the blast radius.